An AWS region, an access key ID, a secret access key and a session token are what the example call needs in order to archive a Claude Managed Agents memory store on Amazon Bedrock, a beta operation. The region goes into the host, `https://bedrock.$AWS_REGION.amazonaws.com`, and into curl's `--aws-sigv4 "aws:amz:$AWS_REGION:bedrock"` option. The key pair is passed as `--user "$AWS_ACCESS_KEY_ID:$AWS_SECRET_ACCESS_KEY"`, while the token travels in `-H "x-amz-security-token: $AWS_SESSION_TOKEN"`. The method that signs the request with these credentials is AWS SigV4.